Comparing a new payroll with the previous one requires the last processed run's totals per person, which Gusto provides through `list_payrolls` and `get_payroll`. Roster, rates and classifications come from `list_employees` together with its compensations. The over-balance check on time off needs available, accrued, used and pending amounts for each policy, matched on policy uuid when the time-off-policies scope required for policy names is missing; those amounts come from `get_time_off_balances`. This mapping is set by the payroll-prep skill in Anthropic's Small Business plugin.